A beekeeper who dabbles in Python wants his assistant to tell him the current temperature at each hive site. He has coordinates for every site and needs a starting skeleton for a function that Claude can call.

The Python Claude Agent SDK calls this a custom tool. He imports `tool` and `create_sdk_mcp_server`, decorates an async function with a name, description and input schema, and wraps it in an in-process MCP server:

```python
from typing import Annotated, Any
from claude_agent_sdk import tool, create_sdk_mcp_server

@tool(
    "get_temperature",
    "Get the current temperature at a location",
    {
        "latitude": Annotated[float, "Latitude coordinate"],
        "longitude": Annotated[float, "Longitude coordinate"],
    },
)
async def get_temperature(args: dict[str, Any]) -> dict[str, Any]:
    return {"content": [{"type": "text", "text": "..."}]}

weather_server = create_sdk_mcp_server(
    name="weather", version="1.0.0", tools=[get_temperature]
)
```

He replaces `"..."` with the reading from a weather API, using `args["latitude"]` and `args["longitude"]`. This code only defines and wraps the tool. Running it requires passing `weather_server` to `query`.